**Why location matters before the board votes**

Because legal requirements differ greatly from place to place, a drafted AI policy that covers common matters like HIPAA for health information may not satisfy a nonprofit's own jurisdiction. Two steps should come before adoption. The first is regional research, with a question such as "What AI-related regulations apply to nonprofits in [your state/region]?" put to Claude. The second is having a lawyer check the policy that Claude drafted against local requirements.